**I heard Ruby isn't supported for Claude tools. True?**

*Our stack is all Ruby and someone on the team says we'd have to switch languages to build anything with Claude. What does Ruby have, and what's missing?*

That overstates it. The Ruby SDK, installed with `gem install anthropic`, supports the Claude API, so calls like `client.messages.create` work from Ruby. It also includes a tool runner, available in beta and reached through the beta namespace:

```ruby
client.beta.messages.tool_runner()
```

The real gap is the Agent SDK, which is not yet available for Ruby, and that may be what your teammate had in mind. In short, Ruby has the Claude API, a tool runner with beta status, and no Agent SDK yet.